**Reviewing a session from its first request to its last**

A full review of a Claude Managed Agents session needs every OpenTelemetry span that the session produced, and two things can scatter them. A later request sent from a new root trace places its spans in a different trace. Multiagent orchestration, when on, can give the session more than one thread. One cross-trace query gathers everything: group the spans by `anthropic.session.id`.